The build finished without errors, but the shell still cannot find the new command. An engineer on a ham-radio logging service compiled Anthropic's `ant` CLI from source so she could try Claude Managed Agents (beta), Anthropic's offering for autonomous agents.

Installing from source uses `go install` and requires Go 1.26.11 or later:

```bash
go install github.com/anthropics/anthropic-cli/v2/cmd/ant@latest
```

Her symptom comes from where the binary lands. `go install` places it in `$(go env GOPATH)/bin`, and that directory has to be on her `PATH`. If it is not there already, she adds it:

```bash
export PATH="$PATH:$(go env GOPATH)/bin"
```

With the directory on her `PATH`, the shell finds `ant`, and she can sign in for local development with `ant auth login`. A colleague on an older Go release needs to upgrade to 1.26.11 or later, or use the curl or Homebrew installer.